A data engineer named Tomás has Claude Code migrating SQL reports, with one part delegated to a subagent, a helper agent that Claude assigns a task to. That part dies with `Agent terminated early due to an API error:` followed by more text, and his instinct is to send the same request again right away.

The text after the colon is the place to start, because it names the underlying error. Tomás should work out what kind of error it is, such as a usage limit or a server error, and follow the recovery steps for that error. If the detail says he hit his session limit, for example, Claude Code blocks requests until the reset time shown.

Once the underlying error clears, he has two options: ask Claude to retry the task, or resume the subagent. The message appears in Claude Code v2.1.199 or later.